`ClientNotification`, `ClientResult`, `ServerRequest` and `ServerNotification` are Model Context Protocol (MCP) union types that reference types deprecated by SEP-2577 (created 2026-04-14, Final), the proposal deprecating Roots, Sampling and Logging. They MUST NOT be modified during the deprecation period and will be updated when the deprecated types are removed. `ClientNotification` includes `RootsListChangedNotification`. `ClientResult` includes `CreateMessageResult` and `ListRootsResult`. `ServerRequest` includes `CreateMessageRequest` and `ListRootsRequest`. `ServerNotification` includes `LoggingMessageNotification`.